Setting `thinking.display` to `"titles"` on the Claude Messages API requests thinking titles, the beta status lines that describe Claude's work while it thinks. The request must stream and must send the `thinking-display-titles-2026-12-01` beta. This Python SDK example does all three with Claude Opus 5.6:

```python
client = anthropic.Anthropic()

with client.beta.messages.stream(
    model="claude-opus-5-6",
    max_tokens=16000,
    betas=["thinking-display-titles-2026-12-01"],
    thinking={"type": "adaptive", "display": "titles"},
    messages=[{"role": "user", "content": "Plan a rollout of a new cache layer."}],
) as stream:
    for event in stream:
        match event.type:
            case "thinking":
                print(event.thinking, end="", flush=True)
            case "text":
                print(event.text, end="", flush=True)
```

A request that doesn't stream can't get titles, so the API treats `"titles"` as `"omitted"`.